Review season arrives, and an account director cannot remember half of what went well this year or what feedback kept coming up in meetings. She wishes something had been collecting it all along. Betty Woods of Miro set up that kind of tracking in Claude Cowork. In a Q&A with Anthropic, she said she built skills in Cowork that pull coaching themes and wins from her meetings, both internal and external, so she can track them for performance reviews. Woods, who is Miro's Scaled Success Lead for Global Programs, said of Cowork, "It even acts as my career coach." These skills are part of a broader Cowork setup, including a project that she describes as the main holder of "who Betty is."